Effort is the Claude API setting that controls how many tokens Claude spends on a response. It is sent in the Messages API request as a named level, such as `low` or `max`. Each Claude model is calibrated differently for these levels, so the token counts that a level produces depend on the model as well as on the prompt.